# How to enable auto-connect for a Claude connector behind an MCP tunnel

Enterprise Managed Auth (EMA), available on Claude Team and Enterprise plans, lets an organization connect its users to your MCP server without an OAuth consent screen. Claude calls the feature auto-connect. Claude presents a signed JWT, the identity assertion, to your authorization server and receives an access token in return.

For a server behind an MCP tunnel, auto-connect works only when the authorization server is on that same tunnel. Both `issuer` and `token_endpoint` need a hostname on the connector's tunnel domain, or Claude refuses the sign-in. On top of the normal authorization server requirements, make these four changes.

1. **Put tunnel URLs in your metadata.** Route the authorization server through the tunnel, then publish split metadata. Write the URLs in lowercase and leave out the port. Values entered under **Tunnel OAuth configuration** have no effect here, because auto-connect ignores them.
2. **Publish the connector's tunnel URL as `resource`.** When your Protected Resource Metadata names an internal hostname, Claude sends the origin of the connector's tunnel URL in its place.
3. **Open outbound HTTPS.** The authorization server fetches signing keys from the assertion's issuer, which is `identity.anthropic.com` or your identity provider. If it uses Claude's Client ID Metadata Document, it must reach `claude.ai` too.
4. **Register a client for Claude.** Either accept Claude's Client ID Metadata Document, or create a client that the administrator enters as **Your own OAuth client**. Dynamic Client Registration isn't supported.

For a connector at `https://docs.abc123.tunnel.anthropic.com/mcp`, the tunnel domain is `abc123.tunnel.anthropic.com`, so the two host-sensitive metadata fields could read:

```json
{
  "issuer": "https://auth.abc123.tunnel.anthropic.com",
  "token_endpoint": "https://auth.abc123.tunnel.anthropic.com/token"
}
```